Many chat interfaces show a greeting from the assistant before anyone has typed. That greeting cannot lead the history sent to the Claude API as an `assistant` entry, because the opening message has to come from the person's side of the conversation. The request should start at the visitor's first message, so that the first element of `messages` has the role `user`.

```typescript
const response = await client.messages.create({
  model: "claude-opus-5-6",
  max_tokens: 16000,
  messages: [{ role: "user", content: "What time zone is Tokyo in?" }],
});
```